Mixed or mismatched intent produces warnings in the Zoom plugin's example `zoom-general` router (knowledge-work-plugins repository). If a query shows SDK and REST intent at once, the advice is to keep the SDK as primary and use REST only for resource workflows. If custom meeting UI and custom video intent both appear, the advice is to prefer the Meeting SDK Component View unless the user explicitly wants a non-meeting session. A primary skill that does not fit meeting embed, custom meeting UI or custom video intent is also flagged. The function responsible is `validateDecision`.

```ts
if (s.customVideo && !['zoom-video-sdk', 'zoom-video-sdk-web'].includes(primary)) {
  warnings.push('custom video intent detected but primary skill is not zoom-video-sdk');
}
```